The maker of a financial-analysis assistant tells a colleague that its prompts are fully hidden from a bank that holds its own bucket, since the stored data is encrypted. The colleague, who is preparing the rollout, wants to check what the bank's staff would see on opening that bucket.

The claim is only partly right under Enterprise Frontier Safeguards (EFS) on Claude Platform. The encrypted portion, called Sealed Safety Data, is unreadable to the bank's team. Two other kinds of content are readable to them: Transcripts, which are readable copies of prompts and responses, and Safety Cases, which the customer's team reviews. These show part of the platform's prompt and instruction text. The developer should plan on the bank seeing some of that text, and should hold the bucket itself if the prompts must be kept from the bank.